**I need cleanup to run after Claude Code exits, so I can't just `exec`. How do I background it properly in a self-hosted runner wrapper?**

Save stdin first and hand it back to the child explicitly. In Claude Code self-hosted environments (public beta on Team and Enterprise plans), the child's stdin carries token rotations and session-end signals from the runner, and a bare `&` severs it. Use file descriptor 9:

```bash
exec 9<&0   # the runner uses 3, and from v2.1.309 reserves 4 and 5
"$CLAUDE_RUNNER_CLAUDE_BIN" "$@" <&9 9<&- &
CHILD=$!
trap 'teardown' EXIT
wait "$CHILD"
```

The first line copies stdin to descriptor 9, the second gives it to the runner's Claude Code binary as stdin, and `wait` keeps the wrapper running so the trap stays alive. `teardown` stands for your own cleanup command.